A checked-in `CLAUDE.md` file may contain material that Claude could work out from the codebase itself, and since Claude Code 2.1.206 a check proposes cutting it. The "claude command missing or broken" warnings, no longer shown at startup since 2.1.203, appear in `/status` and in the same command that runs that check. The command is `/doctor`, also reachable as `/checkup`, which version 2.1.205 expanded into a complete setup checkup able to diagnose problems and fix them.